A release manager has to choose which work to hand to AI agents next, and she fears a faulty change reaching something important. Asked by Anthropic's Boris Cherny in Office Hours what Ramp thinks about as it scales agents, Ramp CTO Rahul Sengottuvelu described a selection rule. Ramp keeps looking for cases where it knows for sure that the worst outcome of, for example, a bug in the code is extremely constrained, while there is also an upside. It was finding more problems like that, he said, and trying to use "this hammer" on them.

He also said Ramp was expecting a massive increase in productivity, especially with the next few models, and so was readying its verification loops, especially CI and CD. The release manager could sort her candidates by worst case and upside, then look at her own CI and CD.